Replit's product cadence has been shaped by the pace of new Anthropic models. Each new release becomes the foundation for a new version of Replit's agent, often shipped the same day, according to Anthropic's case study. Michele Catasta, President and Head of AI at Replit, said early research previews feel "like receiving a shiny toy at Christmas." He also said, "The moment Anthropic launched the new model, we launched our new agent the same day."